**Q: With a memory store on a Claude Managed Agents session, who tells the agent where it is and what's inside? Me or the platform?**

Both, in different parts. The location is the platform's job: for each memory store (a beta feature holding text documents that outlast a session) mounted in the sandbox, a note describing that mount is added to the system prompt automatically.

The contents are yours to explain. The `description` you set at creation is passed along to the agent, so write it for the agent to read. In Python:

```python
store = client.beta.memory_stores.create(
    name="Release Notes Style",
    description="Tone and layout rules for release notes.",
)
```

On Amazon Bedrock the store isn't mounted as a directory; the agent uses service-run memory tools.